Peec AI is a plugin in the Claude marketplace on claude.com. Its listing sums up the plugin's job in one line: "Analyze your brand's visibility across LLMs." An LLM is a large language model, so the subject of the analysis is how visible a brand is across such models. The Peec AI listing carries an "Add to Claude" option for adding the plugin to Claude.